On Monday morning, a project coordinator finds that Claude no longer files her weekly tasks in the tracker. Nobody told her anything had changed. Over the weekend, an administrator named Kofi had tidied up access and switched her group back to view-only.

Kofi changed a Claude Enterprise connector, the link that lets Claude reach another application, from read-write to read-only. The setting is reversible, but the two directions of change have different effects. Widening connector access costs members nothing. Narrowing it needs care, because revoking write access or removing a connector breaks the workflows members built on it, which is what the coordinator ran into.

Best practice is to announce any change to connector access so members are aware of it. A short message from Kofi naming the tracker, the group and the new read-only depth would have warned her.